**Reproducing a tunnel certificate lookup from the terminal**

Something in Yesenia's deployment tooling reports an unexpected certificate expiry date, and she wants to bypass her own code and see the raw reply. A single shell command is enough.

Her tooling uses the Claude Admin API's beta Get Tunnel Certificate endpoint, which retrieves one certificate registered on an MCP tunnel. With `TUNNEL_ID`, `CERTIFICATE_ID` and `ANTHROPIC_API_KEY` set in her shell, the curl call is:

```bash
curl https://api.anthropic.com/v1/organizations/tunnels/$TUNNEL_ID/certificates/$CERTIFICATE_ID \
    -H 'anthropic-version: 2026-10-21' \
    -H 'anthropic-beta: mcp-tunnels-2026-05-19' \
    -H "Authorization: Bearer $ANTHROPIC_API_KEY"
```

A 200 response is JSON, and its example includes the `expires_at` field she wants to compare. The endpoint is deprecated. Existing integrations like hers work with this beta header and the `org:manage_tunnels` scope during the migration window, and then it will be removed. New integrations should use `/v1/tunnels` on the Claude API.